**Am I locked into Anthropic's regex or BM25 matching, or can the search step live in my own code?**

You aren't locked in. Claude Platform's tool search tool runs as a server-side tool, in two variants: `tool_search_tool_regex_20251119`, where Claude builds regex patterns, and `tool_search_tool_bm25_20251119`, where Claude writes natural language queries. In both, the API performs the search for you. These variants are available on Claude 4.5 and later models.

If you don't want that, you can write a custom tool search implementation that runs client-side, meaning your own application does the searching. The server-side tool is the ready-made route, and the client-side one is an alternative that you build yourself.